**Q: How do I see which outside services Claude can link to, and how do I hook one up?**

Those links are called connectors, and you browse them in the Connectors tab of Claude's unified directory, which also holds skills and plugins. In Claude or Claude Desktop, click "Customize" or "Plugins" in the left sidebar (or go to claude.ai/customize on the web), choose the Connectors tab, and open Discover.

The tab shows the catalog of services you can connect Claude to. If you've browsed connectors before, it's the same catalog, now in the unified view. To set up a service, click "Connect" on it, which starts the authentication flow for that service.